Two colleagues try to publish the same badly encoded HTML dashboard as a Claude Code artifact, and both attempts fail, but in different ways. Sam's Artifact tool result names a line and column and ends with `Nothing was published.` Lena, who is still on v2.1.260, gets a refusal that comes from the server.

Their versions account for the difference. Before v2.1.267, Claude Code uploaded an artifact's file without checking whether it was valid UTF-8 text or contained the replacement character `U+FFFD`, and the server refused the publish instead. From v2.1.267 on, Claude Code runs the check itself, refuses before uploading anything, and names the first position to fix. The dashboard file is the real problem for both of them: it needs to be saved as UTF-8, with each `U+FFFD` replaced by the character that was lost.